**Does the complete `AssistantMessage` come after `content_block_stop` in Agent SDK streaming?**

*My code waits for the stop event and then looks for the finished block, but it never arrives.*

It comes earlier than you expect. With partial messages enabled in the Claude Agent SDK (`include_partial_messages` in Python, `includePartialMessages` in TypeScript), the `AssistantMessage` holding the finished content block arrives after that block's `content_block_delta` events but before its `content_block_stop` event:

```text
StreamEvent (content_block_start)
StreamEvent (content_block_delta) - chunks...
AssistantMessage - complete block
StreamEvent (content_block_stop)
```

The same ordering applies to text blocks and to `tool_use` blocks. By the time you see the stop event for a completed block, its `AssistantMessage` has already gone by, so handle or store it when it appears.